**Q: We've mapped out the tasks for a Claude customer support chatbot and the engineers want to start prompting. Who decides what "working" means, and when?**

Settle it before building, and do it with your support team. Together, define success criteria and write detailed evaluations that have measurable benchmarks and goals.

Cover two groups of criteria. The first measures how well Claude performs the tasks you defined: query comprehension accuracy, response relevance, response accuracy, citation relevance, topic adherence, content generation effectiveness and escalation efficiency. The second measures the business impact of using Claude for support: sentiment maintenance, deflection rate, customer satisfaction score and average handle time. Attach a target to each, such as 95 percent or higher for correctly interpreting customer inquiries, or a satisfaction score of at least 4 out of 5.